**Q: My understanding is that Anthropic's Small Business plugin wants bad reviews answered fast, within a couple of days or so. Correct?**

That's correct. The plugin's review-reputation skill advises responding to negative reviews within a couple of days. It argues that timing changes how identical text is received. A complaint answered promptly reads as a business paying attention, while the same words posted a month later read as damage control. The timing advice is stated for negative reviews specifically. Speed does not remove the approval step, since the skill still has each reply drafted for the owner and posted only after the owner has read it.